**One prefix that covers every Claude model on Bedrock. Does it exist?**

Yes, `us`. In Anthropic's table of Claude models on Amazon Bedrock's `bedrock-runtime` endpoint, every model takes the `us` routing prefix, from Claude Haiku 4.5 to Claude Fable 5.2.

The `global` prefix comes close and misses by one model. The deprecated Claude Opus 4.1 (`anthropic.claude-opus-4-1-20250805-v1:0`) is listed with `us` only, so its inference profile ID is `us.anthropic.claude-opus-4-1-20250805-v1:0`. All the other models in the table accept `global`.

The prefix decides where AWS routes the request through cross-region inference and also affects pricing, so weigh that along with coverage. AWS adds prefixes during a model's life, and its Anthropic model cards can differ from Anthropic's table.